`MONGO_URI`, the database connection string, is the user's own secret and not Anthropic's, according to the README of the MongoDB cookbook's self-hosted sandbox for Claude Managed Agents. In a container that the user builds and runs, the README says, it is a normal environment variable that never reaches the control plane or the session event history. A cloud sandbox differs: it has no env-var or vault channel for a database secret, so the credential is kept host-side behind a custom tool instead.